The vendor-agreement-review skill in Anthropic's commercial-legal plugin has a rule for agreements that carry no price. It describes it as typical for the master services agreement (MSA) to set the terms while the Order Form carries the price. When the main agreement states no dollar value, Claude is told to stop and ask the user for the annual contract value (ACV). That question has to come before any escalation math is run or any dollar threshold is applied.